A marketing manager spent weeks building a Project in claude.ai with brand voice instructions and uploaded knowledge. Now his team works with Claude in Slack, and he is hunting for a setting that links their channel to that work.

No such setting exists. Projects in claude.ai don't apply to Claude Tag, which is Claude in Slack. Claude doesn't read a Project's instructions or its knowledge there, and a channel can't be pointed at a Project.

The Slack feature for standing guidance is custom instructions, plain text that Claude reads in every session in a channel. He can write the brand voice rules into the channel's instructions from the **Configure** link in the footer of any Claude reply, unless member edits are blocked. An Owner or Claude Tag admin can also enter them in admin settings.